`error.type` on a deployment run, the record of one trigger attempt by a Claude Managed Agents (beta) scheduled deployment, names the reason session creation was rejected. Example values are `environment_archived_error`, `agent_archived_error` and `session_rate_limited_error`. Next to it, `error.message` describes the problem in words and can identify the resource involved.

```json
"error": {
  "type": "environment_archived_error",
  "message": "environment `env_01abc` is archived"
}
```